No manual paging code is needed to go through a Claude Tag Bundle's host rules, called domain entries, with the Python SDK and the beta Claude Tag API (Claude Enterprise organizations only). A `for` loop receives them from newest to oldest and fetches more pages as required; that is `domains.list`. To read one entry by an ID found there, use `domains.retrieve`:

```python
client = anthropic.Anthropic()
bundle = "capp_011CZkZjLP1cWxj5EtMmdgbq"

domains = client.beta.organization.claude_tag.bundles.domains.list(bundle)
for domain in domains:
    print(domain.id, domain.match.hosts)

entry = client.beta.organization.claude_tag.bundles.domains.retrieve(
    "apr_01Tk7mWb4XcQ9dF2yLs8Vn3e",
    bundle_id=bundle,
)
print(entry.match.hosts)
```